One-click sign-in in Claude Desktop skips any check of an identity provider's SCIM directory. On a split domain, where one domain uses several providers (beta, for centrally managed parent organizations on Enterprise plans and Claude Platform), it can therefore send people to a directory-restricted provider that refuses them once they've signed in. Requests for a setting that names a single identity provider go to the account team. The one-click sign-in itself is configured through device management (MDM), with the setting `loginSsoOrgDomain`.